`param.IsNull(field)` reports `true` for both kinds of explicit JSON `null` in an Anthropic Go SDK request. The first kind comes from `param.Null[T]()`, assigned where a `param.Opt[T]` optional value would go. The second comes from `param.NullStruct[T]()`, assigned where a struct of type `T` would go. In the illustrative parameters below, `Name` is an optional string and `Point` is a struct.

```go
p.Name = param.Null[string]()
p.Point = param.NullStruct[Point]()

param.IsNull(p.Name)  // true
param.IsNull(p.Point) // true
```